On a crime-writing workshop site, the Rust backend occasionally receives a declined request instead of manuscript feedback. The developer would like a second model to try automatically, and looks for a client-side layer to plug in.

Such a layer is known as refusal fallback middleware, and the Anthropic Rust SDK (the beta `anthropic` crate) has none. The replacement on the Claude API is the server-side `fallbacks` feature. It is a beta feature, used through `client.beta().messages()`, and setting a beta field doesn't add its header, so `add_beta()` must be called as well.

Not every platform has server-side `fallbacks`. Where it is missing, the application detects the refusal and retries on the fallback model itself:

```rust
use anthropic::types::messages::StopReason;

match message.stop_reason {
    Some(StopReason::Refusal) => {
        eprintln!("Refused: {:?}", message.stop_details);
        // send the request again with the fallback model
    }
    _ => println!("{}", message.text()),
}
```

Here `message` is the reply to the first request.